Claude Managed Agents and the Batch API share a status in workspaces on Enterprise Frontier Safeguards (EFS, in beta): both are partly supported, and neither is eligible for Zero Data Retention (ZDR). Sessions run only in some EFS workspaces, and Anthropic stores each session's data, including prompts and responses. Some organizations can't use the Batch API in an EFS workspace at all. Where they can, Anthropic stores a batch's prompts and responses outside the customer's bucket for up to 29 days.